Which declarations give Claude both a way to find current data and a place to run analysis on it? Two entries in a Claude API request do so, shown here without the rest of the request body:

```json
{
  "tools": [
    { "type": "web_search_20260209", "name": "web_search" },
    { "type": "code_execution_20260521", "name": "code_execution" }
  ]
}
```

The entry named `web_search` handles finding sources, while the entry named `code_execution` lets Claude process, tabulate or visualize the results in Python. Together they form the `tools` array of the research agent pattern.